**What exactly counts as "adding" a repository to a Claude Tag Bundle?**

*I assumed it meant a repo Claude couldn't touch before.*

The definition is about the list, not about prior access. For Update Bundle Repositories in the Claude Tag API (beta, Claude Enterprise only), an entry is added when a current read doesn't return it in that same list. Swapping `acme/*` for `acme/api` qualifies, even though the wildcard was broader. A name that only an earlier read returned also qualifies.

Every added entry has to be in a connected GitHub organization. On github.com, that means Claude's GitHub App is installed and the organization is connected in claude.ai. On a GitHub Enterprise host set up in claude.ai, that host's GitHub App must be installed. An entry naming one repository also requires that the GitHub App reach it.